**Q: Entra shop, Windows devices. How do I get click-free sign-in to a managed MCP server in Claude Desktop?**

Set the server's **OAuth** menu to **Bring your own client** and turn on **Auto-connect** (`oauth.autoConnect`), which needs Claude Desktop 20.10192.0 or later. For Microsoft Entra ID, put your tenant's ID in **Tenant ID**, then change **Sign-in flow** from its default, **System browser**, to **OS identity broker (WAM / Company Portal)**. The **Sign-in flow** field appears only after **Tenant ID** is filled in. Claude Desktop then signs in with the work account that the user added to Windows. Fill in **Client ID** and **Scope** too, since Claude Desktop doesn't load the entry without them. Users on macOS and Linux still sign in with a click.